Masking text before Claude ever receives it means no sent turn has to be rewritten afterward, which is why a harness that redacts as a habit should do so ahead of the first send. When a secret, injected text or personal data requiring deletion has already been sent, taking it out of the history is still correct, and the change should stand. Reverting it for the sake of preserved thinking, the reuse of earlier `thinking` blocks, would put reasoning ahead of safety and privacy.